**Q: I'm new to the riv2025-long-horizon-coding-agent-demo code and trying to trace where the security rules come from. What does `claude_code.py` depend on?**

In this Anthropic repository, `claude_code.py` depends on five modules under `src/`. It gets `bash_security_hook`, `universal_path_security_hook` and `track_read_hook` from `src/security.py`, and all constants from `src/config.py`. `TokenTracker` comes from `src/token_tracker.py`, `LoggingManager` from `src/logging_utils.py`, and `get_project_prompts_dir` from `src/session_manager.py`.

The security rules sit one level further down. `src/security.py` itself depends on `src/config.py`, reading `ALLOWED_BASH_COMMANDS` (the allowlist of bash commands) and the `BLOCKED_*_PATTERNS` constants from it. The hooks therefore live in `src/security.py`, while the lists that they draw on are defined in `src/config.py`.